A business owner in Scotland is about to accept a settlement and has been told to review it with a legal professional first. He has no solicitor and asks where to look.

The `matter-update` skill in the litigation-legal plugin of anthropics/claude-for-legal includes a pointer in the message that non-lawyer users see at its settlement-acceptance gate, the check that applies before an acceptance is logged. It says a professional regulator's referral service is the fastest starting point for finding a licensed attorney, solicitor, barrister or other authorised legal professional. It names the state bar in the US, the SRA or Bar Standards Board in England & Wales, and the Law Society in Scotland, Northern Ireland, Ireland, Canada and Australia, or the jurisdiction's equivalent elsewhere. For him, that means the Law Society.